**Ending a script in Managed Agents async tools**

Ending a script, in a Claude Managed Agents session (beta) with async tools, makes the server close every open call of that script, including calls that wait on you for an answer. Scripts are where the agent makes its tool calls. The server ends one in cases such as these:

* You interrupt the agent.
* The agent ends the script.
* The server can't resume it.
* The thread's open scripts pass their memory limit.
* A rule at the budget cap ends it.
* An error ends the scripts.
* A stop other than the budget fails a workflow run's thread.